**Q: I'm about to write a big onboarding doc for Claude Code explaining our folder structure, naming conventions and test framework. Is that the right place to start?**

Probably not. Claude begins every task in Claude Code by reading your code, and it finds the file layout, conventions, test framework and the way existing components are built on its own, usually faster than you could explain them.

Spend your writing on two other kinds of information. The first is knowledge that was never in the repo: a decision your team made in a meeting, a deploy process that lives in one person's head, or the environment variable your integration tests need. The second is knowledge that is in the repo but takes a few minutes of digging, which Claude would otherwise repeat at the start of every session.